A permission prompt can still appear in Claude Code after a prompt-based hook has passed an action, and this is the expected behavior. In a hook of `type: "prompt"`, a Claude model returns a JSON decision, and a passing decision only means that the action proceeds through its normal handling, the same as without that hook. The passing value is `"ok": true`.